# How Claude Code waits for MCP servers that are still connecting

An MCP (Model Context Protocol) server gives Claude Code access to outside tools, databases and APIs, and it may still be connecting in the background when you send a request. If that request needs the server's tools, Claude waits for the server before it continues. The mechanism for the wait depends on the configuration.

Tool search is the default configuration. Under it, Claude looks tools up with a `ToolSearch` call, and the wait for a connecting server takes place inside that call. Tool search also covers a server that finishes connecting partway through Claude's work: Claude Code lists the server's tool names to Claude on the next request of the same turn, so Claude can search for those tools and call them before you send another message.

When tool search is not in use, Claude relies on a separate tool named `WaitForMcpServers`. Setting `ENABLE_TOOL_SEARCH=false` produces such a configuration. So does running a model earlier than Claude Opus 4.5, Claude Sonnet 4.5, and Claude Haiku 4.5 on Google Cloud's Agent Platform. These are examples, and other configurations without tool search may exist.

A Microsoft Foundry deployment hosted on Azure follows a third pattern. Claude begins on the tool-search path and not with `WaitForMcpServers`, because Claude Code learns of the deployment's server-side rejection only from the API. Claude Code then switches that deployment to upfront loading. From that point on, when a server finishes connecting, its tools become available on Claude's next request.